Fine-grained control over each turn of a conversation that uses Claude's memory tool calls for a function that hands control back after a single API call. Among the Python helpers of the Claude Cookbook memory and context management notebook, `run_conversation_loop()` does not fit, because it keeps going until Claude stops using tools. The matching choice in `demo_helpers.py` behaves the same way but stops after one call, and it is named `run_conversation_turn()`.

```python
from memory_demo.demo_helpers import (
    run_conversation_loop,
    run_conversation_turn,
)
```